**`--kill-session-after-min` before v2.1.260**

`--kill-session-after-min` sets a session limit on the Claude Code self-hosted runner, part of self-hosted environments (public beta on Team and Enterprise plans). Before v2.1.260, the runner terminated every session that reached this limit and counted each one in the Prometheus counter `sessions_interrupted_total`. From v2.1.260, a session released at the limit counts in `sessions_completed_total`. The interrupted counter then takes the sessions that the runner terminates because they were still on it when the `SELF_HOSTED_RUNNER_MAX_LIFETIME_GRACE_MS` grace window ended.